`allowedWorkspaceFolders`, the managed-configuration key that lists the folders Claude can use in Claude Desktop on 3P (third-party), should not include a user's home folder. A home folder holds SSH keys and shell start-up files, and Claude can read and write in any listed folder, subfolders included, unless the entry's `mode` is `ro`. Although `~` is accepted at the start of a path, an administrator should use it to reach a narrower folder, such as `~/projects`, rather than listing `~` alone.